**Q: Any tips for wording a `/goal` condition in Claude Code so it still makes sense many turns later?**

Conditions that hold up over a long run usually contain three things:

* **A single measurable end state**, such as a test result, a build exit code, a file count or an empty queue.
* **A stated check** telling Claude how to prove it, like "`npm test` exits 0" or "`git status` is clean".
* **The constraints that matter**, meaning whatever must not change along the way, like "no other test file is modified".

The check matters because the evaluating model sees only what Claude surfaces in the conversation. For example:

```text
/goal all tests in test/auth pass, npm test exits 0, and no other test file is modified
```